Anthropic's Claude Cowork Product Guide gives illustrative prompt pairs for research and synthesis and for inbox and messaging. It rates "Summarize what's happening with the pricing project" and "Find anything important in Slack" as less effective. The effective research version reads: "Read the docs in my Drive folder 'Pricing 2026' and the last two weeks of #pricing-wg in Slack. Summarize where we've landed on the enterprise tier debate and what's still open. Skip anything older than April 1." Both effective versions name exactly what to read, set a time window, say what to surface, and say what to skip.